**Q: Could someone show a before and after? Our Messages API calls use Claude Opus 5.5 in fast mode, and our platform has no fast mode for Claude Opus 5.6.**

A: You have two options, and they apply to Claude Opus 5 users too: use Claude Opus 5.5, or move the request to standard speed. For the second, start from this:

```json
{
  "model": "claude-opus-5-5",
  "max_tokens": 4096,
  "speed": "fast",
  "messages": [{ "role": "user", "content": "..." }]
}
```

Change the model ID and delete the `speed` line:

```json
{
  "model": "claude-opus-5-6",
  "max_tokens": 4096,
  "messages": [{ "role": "user", "content": "..." }]
}
```

`max_tokens` and `messages` stay the same. Drop the `fast-mode-2026-02-01` beta header too if you send it. Leaving `speed` in would make the Claude Opus 5.6 request return an error on your platform.